A high school biology teacher named Hana has had Claude draw a map of the topics in her ecology unit. Two branches sit in the wrong place, and she wonders whether she must explain every correction in words or can simply fix the drawing herself. With tldraw, a drawing plugin on the Claude marketplace, she can edit it directly. The tldraw listing says that when a user edits the drawing, the AI sees the changes in real time. It can then build on those changes, refine them, or use them as a starting point for other tasks. Hana moves the two branches and asks Claude to continue from her arrangement. Her edited map could also be the starting point for a different task, such as planning the order of her lessons.